**Is `ACTIONS_ID_TOKEN_REQUEST_TOKEN` itself the JWT I write to the file for Claude federation? The name suggests so.**

No, it is the credential you use to ask GitHub for the JWT. For Workload Identity Federation (WIF) in GitHub Actions, send it as a bearer token to `ACTIONS_ID_TOKEN_REQUEST_URL`, append the audience `https://api.anthropic.com` to that URL, and save the `value` field of the response:

```bash
curl -sS -H "Authorization: Bearer $ACTIONS_ID_TOKEN_REQUEST_TOKEN" \
  "$ACTIONS_ID_TOKEN_REQUEST_URL&audience=https://api.anthropic.com" \
  | jq -r .value > "$ANTHROPIC_IDENTITY_TOKEN_FILE"
```

`jq -r .value` extracts the identity token, and the redirect places it in the file that the Anthropic SDK reads. The job needs the `id-token: write` permission, since GitHub issues identity tokens only to jobs that request them.